**Q: I'm using Claude's official computer use tool. Am I right that injection screening is already on and I don't pay extra for it?**

Correct. Anthropic's May 2026 article "Best practices for computer and browser use with Claude" says that when you use the official `computer_20251124` tool type via the API, prompt injection classifiers run automatically on every request. They evaluate screenshots and other content for signs of planted malicious instructions. The protection is on by default, with nothing to configure. Because the classifiers operate in parallel with the main model inference, Anthropic says they add approximately zero latency and no additional cost. A plain tool definition is enough:

```python
tools = [
    {
        "type": "computer_20251124",
        "name": "computer",
        "display_width_px": 1280,
        "display_height_px": 720,
    }
]
```